In the logs of a warehouse restocking agent, a developer finds an error result for a supplier-lookup tool that her code never sent. Her real answer, posted seconds later, had no effect.

The server closed that call first, which can happen in a Claude Managed Agents session created with async tools (the agent works on while calls run). When the server ends a script, it closes the script's open calls. Examples are a `user.interrupt`, which ends all scripts on the threads it reaches, and the agent ending the script itself. A waiting call is also closed when its tool is removed from the primary thread's agent, and in that case the script continues.

For each closed call the server writes an error result. With a custom tool, this is a `user.custom_tool_result` that the client didn't send. Any answer arriving afterwards is ignored.